A help desk company has one shared service that answers tool calls for sessions started by several product teams. Some teams let their agents keep working during slow calls and others don't. The service currently relies on a hand-kept spreadsheet to tell which is which.

The session itself carries the answer in Claude Managed Agents (beta, header `managed-agents-2026-04-01`). Async tools, which let an agent work while its tool calls run, are set at creation. Code that handles a session it didn't create can check `async_tools` on the session response to select how it answers calls. Java and PHP spell it `asyncTools`, and C# and Go spell it `AsyncTools`. In Python, given the response for a session with the setting on:

```python
print(session.id, session.async_tools.type)  # sesn_01... enabled
```

The service should tolerate a `type` or a field in `async_tools` that it doesn't recognize, instead of crashing on it.